**Q: Building a helpdesk-style bot on Claude Managed Agents that fields questions all day. Should I write a rubric for each reply?**

No. An outcome, meaning a rubric that the harness grades and iterates against, is not something you define per answer. It suits a job that ends in a single checkable deliverable, like one report or one dataset.

Your bot handles a stream of questions, so begin its session with a conversational kickoff. The same choice applies to any interactive job: a chat surface, or a setup where a human in the loop steers the agent as it works. A quick test is to ask whether the job finishes with one thing you could grade. If it keeps answering requests or responding to a person, go conversational.